Allowing `/storage/` on a Google Cloud connection in Claude Tag's federated agent access can be too broad, because a prefix that short can also match a Model Context Protocol (MCP) endpoint served from the same host as the REST API. Versioned entries such as `/storage/v1/` and `/bigquery/v2/` are the form to use. Claude's uploads and downloads go to separate paths, for example `/upload/storage/v1/`, `/download/storage/v1/`, and `/resumable/upload/bigquery/v2/`, so those are listed separately when Claude needs them. Admins enter these values under **Path prefixes** in the connection's **Edit connection** dialog.